`inferenceModelPricingEnabled` is a Claude Desktop setting for third-party (3P) deployments that shows estimated cost. Version v4.16336.0 (2026-11-03) extended it: when it is on, each session's estimated cost shows above the message box in Cowork, Chat and Code, not only on the Usage page. One exception applies. Where `sessionStatusLine` is set, the line from its program shows in that spot instead.